Priya builds a live transcript viewer that streams Claude's output through the Anthropic Python SDK. Her handler treats every "block finished" event as a whole piece of content and saves it. She has turned on the beta option that continues responses stopped at a limit, and she now needs to recognize pieces that were cut off.

Version 2.25.0 of the SDK (2026-12-22) made streaming handle incomplete blocks and replayed output. From that release, the `content_block` of the beta `content_block_stop` event can also be a `BetaIncompleteContentBlock`. It has that type when a block was cut off with `resumption` enabled. Resumption is the beta feature used by sending `resumption-2026-10-08` and enabling `resumption`.

Priya's handler should check whether `content_block` is a `BetaIncompleteContentBlock` before it records the block as finished.